**Q: Do I have to spell out every step for Cowork?**

You don't. A good Cowork prompt describes the end state you want, and Claude plans the steps from there. When parts of the workflow are independent of each other, Claude runs them in parallel. For a batch of vendors, the prompt can be as short as this:

```
I need to onboard several vendors. Their documents are spread across my desktop.
For each new vendor:
- Create an NDA and MSA from the templates
- Fill out an onboarding form
- Afterwards, add all information to the vendor tracker spreadsheet
Organize all the new documents on my desktop.
```

It lists the results (contracts, forms, an updated tracker, tidy files) and leaves the detailed planning to Claude.